**Q: What tools does Claude Code actually have to work with?**

Claude Academy's course on Claude with Google Cloud's Vertex AI describes Claude Code as having these generic, flexible tools:

- `bash` runs commands.
- `glob` finds files.
- `grep` searches file contents.
- `LS` lists files.
- `read` reads a file.
- `write` creates a file.
- `edit` edits a file.
- `webfetch` fetches a URL.

Each is a general-purpose action rather than a solution to one particular coding chore. The course uses the list to illustrate a principle for building agents, where Claude receives a goal plus tools: reasonably abstract tools that can be combined work better than hyper-specialized ones.